**Q: Which DrugBank plugin tools in Claude deal with projects and the blocks inside them?**

A DrugBank project is a page of data blocks and note blocks, and the DrugBank plugin for Claude lists tools for both levels.

Project tools: `create_project`, `list_projects`, `get_project`, `set_project_status` and `update_project_overview`.

Block tools: `get_block`, `add_data_block`, `add_note_block`, `update_data_block`, `update_note_block`, `refresh_data_block`, `move_block`, `restyle_block`, `remove_block` and `mark_block_reviewed`.

The connector writes to your own DrugBank projects when you ask it to, and your organization's administrators can limit which actions are allowed. An active Biopharma OS account is required to use the plugin.